Looking up a shipping rate, purchasing a label and finding out a package's delivery status are all tasks that a user can hand to Claude in conversation. The same is true of confirming which carriers are live, adding insurance coverage, and checking on a claim. These requests become possible once the user connects an EasyPost account through the EasyPost plugin in the Claude marketplace.